Without threading, every call in a Claude API conversation uploads the full history, and the API has to handle that history again before the model begins. The client experiences this as a longer time to first token (TTFT). Sending just the new messages on the second and later calls removes the repeated upload and shortens that client-side wait. The feature that allows it is the message thread, set through the `thread` field.